`webhook_error` and `relay_error` are the two categories on **Recent errors** entries in Claude Enterprise Inference hooks. The first means a problem with your AI security server's endpoint or the connection to it. The second, paired with `DlpWebhookRelayError`, means a failure inside Anthropic's systems: your server usually wasn't contacted, and nothing counts toward the circuit breaker that stops enforcement. Entries give the time and error type but never request content or the endpoint URL. The list keeps the 10 latest failures and clears an hour after the last one.